Lunch comes and goes while the Python eval of a pet-adoption profile writer works through its animals one after another. Its developer has stopped trying small prompt ideas because each check against the Claude API takes hours.

The runner should execute cases concurrently and bound the in-flight requests near the account's rate limit, for example with an `asyncio.Semaphore`. Here `limit` and `run_and_grade` are the developer's own names:

```python
sem = asyncio.Semaphore(limit)  # set near the account's rate limit

async def run_case(case):
    async with sem:
        return await run_and_grade(case)
```

A full pass then finishes in minutes rather than hours, and that fast turnaround is what makes iterating on the result practical. Calls that still return a 429 or overloaded error need jittered backoff with capped attempts.